A developer of a language-learning app left an agent auditing lesson content. Every batch of helpers respected its size limit, yet the agent kept sending new batches and consumed much of the quota.

The agent was adapted from Claude Platform's orchestration mode example, in which the model delegates to parallel subagents through a Workflow tool. The example has two fan-out caps. `MAX_TOTAL_SUBTASKS` bounds how many subtasks one Workflow call may queue, and `MAX_CONCURRENT` bounds how many subagents run at once. Neither one totals launches over multiple calls.

Budget enforcement, a typical addition in a production harness, closes that gap. The harness keeps a count of all subagents launched during the whole session and refuses to go past a hard cap, so a runaway plan cannot exhaust the quota. The developer implements this counter and refusal in the harness code.